# Versioned tool types in the Claude Messages API

Besides custom tools, the `tools` array of `POST /v1/messages` accepts entries identified by a versioned `type` string. Three of them are the bash tool, the code execution tool and the browser toolset.

```json
[
  { "type": "bash_20250124", "name": "bash" },
  { "type": "code_execution_20260521", "name": "code_execution" },
  { "type": "browser_toolset_20260801" }
]
```

The listing shows the shape of each declaration. The bash tool pairs the type `bash_20250124` with the fixed name `bash`.

Code execution always takes the name `code_execution`, while its type selects one of four versions: `code_execution_20250522`, `code_execution_20250825`, `code_execution_20260120` or `code_execution_20260521`.

The browser toolset differs from both in having no `name`. One entry of type `browser_toolset_20260801` declares the entire browser tool family. When members are disabled through the entry's `configs` field, the model is served the family's tool with those members removed from its schema.

Several optional fields are shared among custom, bash and code execution definitions:

| Field | Custom tool | Bash | Code execution |
|---|---|---|---|
| `allowed_callers` | Yes | Yes | Yes |
| `cache_control` | Yes | Yes | Yes |
| `input_examples` | Yes | Yes | Not a field |

`input_examples` is an array of objects. `allowed_callers` is an array drawn from four values: `"direct"`, `"code_execution_20250825"`, `"code_execution_20260120"` and `"code_execution_20260521"`. The version `code_execution_20250522` is a valid tool type but is absent from that list of caller values.